**Q: So for the cookbook-audit skill, I should write model names as plain aliases with no date on the end?**

Correct. The Technical Requirements in the cookbook-audit skill's checklist (anthropics/claude-cookbooks) say to use non-dated model aliases and never dated IDs like `claude-sonnet-4-5-20250929`. The model name should also be defined as a constant at the top of the notebook, for example:

```python
MODEL = "claude-sonnet-5-5"
```

The same group has several other requirements. The notebook should be executable without modification, with API keys as the one exception. It should use non-deprecated API patterns and include dependency specifications. It should also be assigned to a primary category and have relevant tags.